**The session create and event stream calls, side by side**

`client.beta.sessions.create()` starts a session on Claude Managed Agents (beta), and `client.beta.sessions.events.stream()` delivers its events. Together they replace your agent loop. The HTTP forms are `POST /v1/sessions` and `GET /v1/sessions/{session_id}/events/stream`; the CLI forms are `ant beta:sessions create` and `ant beta:sessions:events stream`. Run a test session before production traffic uses the migrated flow. In Python:

```python
session = client.beta.sessions.create(
    agent={"type": "agent", "id": agent.id, "version": agent.version},
    environment_id=environment.id,
)

with client.beta.sessions.events.stream(session.id) as stream:
    for event in stream:
        print(event.type)
```